**An export button that works in one place and not another**

Oluwaseun's workout log renders inside Claude with a button that saves the week as CSV. It works when he tests it, but one user's attempts all end in an error with code `-32601` and the text `Method not found`.

The log is an MCP App, an MCP server's interactive UI, and the button calls `app.downloadFile` (`@modelcontextprotocol/ext-apps` 1.1.2 or later). This error means that Claude doesn't offer downloads where that view, the rendered instance of his UI, appears. The fix is to check `app.getHostCapabilities()?.downloadFile` before sending, each time a view starts and after `app.connect()` resolves:

```ts
await app.connect();
const button = document.querySelector("#export");
if (!app.getHostCapabilities()?.downloadFile) {
  button?.remove();
}
```

With this TypeScript, the button remains only where `downloadFile` is set. Elsewhere, Oluwaseun offers the log another way, such as text that the user can copy.